Four tools are what Claude has available when it works with a user's WorkOS workspace, even though the integration covers 300+ operations across the WorkOS platform. They are named `query`, `mutate`, `whoami` and `list_operations`. This set of four belongs to the WorkOS connector, the official integration from WorkOS that appears in the Claude marketplace.